An administrator at a recipe-app company left a laptop on a train with an open session. The company has three private links between Claude and its internal servers, and the engineer wants to start auditing their credentials straight away.

Order matters here. The links are MCP tunnels in Claude Enterprise, and the administrator holds an Owner role. When an Owner's account could be compromised, securing that account is the first job. The tunnel check begins only afterward.

The check then covers each active tunnel, so all three in this case. For every one, the engineer lists the certificate authorities (CAs) that should be present, and an Owner compares that list with **Certificates** on the tunnel's page and checks the tokens. If only the Owner's account could be compromised, archive only a tunnel that has an unknown certificate or token, because archiving is permanent.